An optometry chain's developer names one workspace "patients" and another "back-office", and counts on that boundary to keep eye-exam notes apart from the Claude supplier-email tool that is due to get extra safeguards.

For Enterprise Frontier Safeguards (EFS), a beta feature on Claude Platform, that boundary is drawn at the wrong level. EFS is turned on per workspace, but the rule on protected health information (PHI) applies per organization. In the Verification Portal, the customer confirms that an organization doesn't process PHI, and Anthropic keeps a record of it, the no-PHI record. From then on PHI stays out of the whole organization, and a separate workspace isn't enough.

The chain therefore needs two organizations: one free of PHI for the supplier-email tool with EFS, and another, which doesn't get EFS, for the exam-note workload.